A site reliability engineer hand-crafts a POST to test an MCP server. The JSON is well formed and calls a tool with `"params": {"name": "foo"}`, yet the reply is HTTP 400.

The likely gap is a header. SEP-2243 (created 2026-02-04, Final) requires `tools/call`, `resources/read` and `prompts/get` requests on the Model Context Protocol's Streamable HTTP transport to carry `Mcp-Name`, which mirrors `params.name` or `params.uri`. If `Mcp-Name` is omitted while the body has the value, the server MUST reject the request with 400 and the `HeaderMismatch` error code: `-32001` in the SEP, `-32020` in the current MCP specification. An intermediary such as a load balancer MAY also reject it with a 400 status code. The engineer's tool call needs both standard headers:

```http
Mcp-Method: tools/call
Mcp-Name: foo
```